**Recognizing a OneLogin email mismatch from login behavior**

A developer tries to authenticate in the Claude Code CLI and gets an error saying the emails don't match. A colleague types one address when logging in to Claude, then sees another address in the SSO callback with the prompt "Please confirm your email." In an Enterprise plan or Console organization that provisions seats with SCIM through OneLogin, either report suggests that provisioning and single sign-on are sending different emails. That condition is the OneLogin SSO/SCIM email mismatch.